**`set disable-completion on` in a worker's inputrc file**

`set disable-completion on` switches off completion in the shell behind the `bash` tool of a worker for a self-hosted Claude Managed Agents server. Left on, completion consumes each tab character in a command the agent sends. The line goes in a two-line file, and the `INPUTRC` variable points to that file when the worker starts:

```bash
cat > "$HOME/.config/cma/worker.inputrc" <<'EOF'
$include /etc/inputrc
set disable-completion on
EOF
```

Store the file somewhere like `$HOME/.config/cma`. Inside the working directory, the agent's file tools could rewrite it.